`unreadable` and `not_applicable` both leave an AI security server without a Microsoft Purview label, for different reasons. They are `sensitivity_labels.type` answers in the file frames sent by the beta file checks of Claude Enterprise Inference hooks. `unreadable` describes a file that can hold a label although Anthropic couldn't read one. `not_applicable` describes a kind of file, such as an image or a text file, from which Anthropic doesn't read labels. Neither is tamper-proof: encrypting a file can produce the first, and placing a labeled file in a ZIP file can produce the second.